Two mistakes are possible when watching the migration in a Kubernetes rollback of self-hosted Claude Managed Agents: looking too late and reading the wrong log. A failed migration's log vanishes, so it is read in one terminal while Helm waits on the server chart in another, and the server `helm upgrade` is rerun if the moment passes. A log with the new release's number after `binary:` is the wrong one, so the operator retries until the old number shows. With `$server` set to the server Deployment's name, the command is `kubectl -n cma-server logs job/$server-migrate`.